A graduate student copies an analysis script onto the lab's older workstation. The script stops at the line that registers her data with the model, because Python cannot find `setup_anndata`.

The scvi-tools environment setup reference in the bio-research plugin (GitHub repository anthropics/knowledge-work-plugins) lists this as a known compatibility issue. It affects scvi-tools versions below 1.0, and the listed solution is to upgrade to 1.0 or later. The 1.x release introduced breaking changes: data setup moved from the deprecated `scvi.data.setup_anndata(adata, ...)` to a method on each model, such as `scvi.model.SCVI.setup_anndata(adata, ...)`.

She upgrades and then checks which API she has:

```bash
pip install --upgrade scvi-tools
```

```python
import scvi

if hasattr(scvi.model.SCVI, 'setup_anndata'):
    print("Using scvi-tools 1.x API")
else:
    print("WARNING: Using deprecated 0.x API - please upgrade")
```